**The agent cannot read the manual it was pointed to**

An appliance-repair helper tells its agent to open a manufacturer's page, but the fetch comes back as an error and searches never show that manufacturer. The developer is puzzled, since these tools run on Anthropic's servers, not in the sandbox.

In Claude Managed Agents (beta, header `managed-agents-2026-04-01`), a cloud environment with `limited` networking applies `allowed_hosts` to `web_search` and `web_fetch` too. Fetching a URL on an unmatched host returns an error result to the agent, and search drops results from unmatched hosts. An empty list means no page or search result ever comes back. Neither `allow_package_managers` nor `allow_mcp_servers` adds hosts for these tools. The fix is to list the host in the Python SDK `config`:

```python
"networking": {"type": "limited", "allowed_hosts": ["manuals.example.com"]},
```

A host added for these tools also becomes reachable from the sandbox.